**Which headers does listing models take?**

*I'm writing a thin HTTP wrapper around the Claude API and want to expose the right header options for the call that lists models. Which ones does it accept, and are they mandatory?*

The beta List Models endpoint, `GET /v1/models`, accepts three headers, and all three are optional. Two of them, `anthropic-version` and `anthropic-workspace-id`, are strings. The third, `anthropic-beta`, is an array of `AnthropicBeta` values. In your wrapper, each can be an optional argument that is sent only when the caller sets it.

This request sends `anthropic-version` alongside the API key and leaves the other two out:

```bash
curl https://api.anthropic.com/v1/models \
    -H 'anthropic-version: 2026-10-21' \
    -H "Authorization: Bearer $ANTHROPIC_API_KEY"
```